**Q: I'm new to the `anthropic` gem and want to contribute. Is the code written by hand, or does a tool produce it?**

It's a mix of both. The Anthropic SDK for Ruby, published as the `anthropic` gem from the repository anthropics/anthropic-sdk-ruby, is the official Ruby SDK for the Claude API. Much of its code is generated from the OpenAPI spec, the machine-readable description of the API. Hand-written code is layered on top of that. The helpers under `lib/anthropic/helpers/**` cover streaming, tools, input schemas and platform clients, and the credentials code, middleware and examples are also written by people. The repository's CLAUDE.md contributor guide describes this structure, while setup instructions live in CONTRIBUTING.md.